Traffic to the Claude API once a minute is expected from a self-hosted Claude Managed Agents server that uses the Claude API as its inference provider. Those requests validate the server's model-call credential, first when the server starts and afterward at 60-second intervals by default. No inference is run for them. An operator who wants a different interval changes `health.check_interval`.